On Fridays, Colette owes her director a summary of the marketing team's week. Some weeks it also goes to the sales lead, and some weeks she skips it. She wants the writing done for her without giving up the choice of who receives it.

A Friday recap routine in her direct message (DM) with Claude Tag does this. She tells Claude once when to post and what to include, and each Friday Claude drafts the week's recap in the DM, where it can read her calendar, email and documents. The draft arrives as a note, which Claude Tag calls an artifact, and she can forward it.

Claude does not send the recap. Colette reads the note and decides whether to forward it and to whom, and until she does, it sits in a DM that only she can read.